**Our internal Claude Code plugin catalog is on a plain `http://` address, and the script that generates our auth header never seems to run. What's going on?**

The scheme is the cause. When a marketplace is registered from a `url` source, meaning the address of a hosted `marketplace.json`, Claude Code runs that source's `headersHelper` command only if the URL starts with `https://`. The `headersHelper` is the command that prints HTTP headers as a JSON object, typically a short-lived token.

With any other URL prefix, the command doesn't run, and requests carry only the headers you listed in the source's static `headers` field. To have your generated token sent, serve the marketplace from an address that begins with `https://` and register that URL as the source.